# Troubleshooting: plugins and plugin MCP tools in console-managed Claude Code

These entries cover Claude Code in the terminal when an administrator manages it from the Enterprise Admin Console, under **Organization settings > Desktop 3P**.

**A tool set to Blocked in Organization plugin settings is still usable.**
On the **Plugins** page, **Organization plugin settings** applies to a plugin's MCP server with the matching **Server name**: Claude can't use a **Blocked** tool, and Claude Code asks before an **Ask each time** tool. Look for an entry with the same name in **Managed MCP servers** on the **Connectors** page. When one exists, Claude Code uses only that entry's **Tool policy**, even if the entry has none. Set **Blocked** and **Ask each time** on that entry.

**A server from Managed MCP servers doesn't show up in the terminal.**
This is expected, because Claude Code doesn't add those servers in the terminal. Each entry's **Tool policy** is applied to a plugin's MCP server that has the same name or URL.

**MCP tool calls need a different time limit.**
**MCP tool call timeout** on the **Connectors** page sets the default time limit for an MCP tool call.

**One of the organization's marketplaces is missing from `/plugin`.**
Entries from **Plugin marketplaces** are listed in `/plugin` as `offered by your organization`, but some are skipped. Examples are a marketplace that needs a helper script and one that sets a level for each plugin.

**A plugin from the plugin directory doesn't load.**
Under the **Plugin marketplaces** setting, developers can't use `/plugin directory`, and plugins installed from that directory don't load.